Local redirect URIs let desktop and CLI apps receive the Sign in with Claude (beta) callback, the redirect that carries the one-time code, on the device that started the sign-in. When a CLI runs over SSH, the user forwards the local redirect URI's port so that the callback reaches the tool. Manual entry is no substitute: the app must never let anyone paste in the callback's URL or a code taken from the callback.